Each time the train enters a tunnel, a screenwriter's desktop outlining tool loses its feed from a running Claude agent. The developer's recovery code downloads the backlog and subscribes to new activity afterwards.

The Java reconnect pattern for Claude Managed Agents reverses those steps. The stream opens first and buffers incoming events, the history is listed inside the same `try` block, and live iteration starts last:

```java
try (var stream = client.beta().sessions().events().streamStreaming(session.id())) {
    for (var past : client.beta().sessions().events().list(session.id()).autoPager()) {
        // record this event's id
    }
    for (var event : stream) {
        // skip recorded ids, handle the rest
    }
}
```

These calls sit in the SDK's beta namespace, and looping over `stream` directly needs Java SDK 3.3.0 or later. Paused tool calls still need answers, including an `ask` in the history that has neither a confirmation nor a result.